**`ignore_changes` for memory documents in Claude Managed Agents**

`ignore_changes = [content]`, placed in a `lifecycle` block, belongs on the `anthropic_beta_memory` resource of any document that agents own:

```hcl
resource "anthropic_beta_memory" "notes" {
  # other arguments

  lifecycle {
    ignore_changes = [content]
  }
}
```

Agents edit memory documents during sessions. If an Anthropic Terraform provider configuration manages the same document's content, it can overwrite those edits. The setting goes on each resource individually, for the documents whose content agents maintain.